After moving from the Claude API to Amazon Bedrock, a travel journal app finds that some landscape photos no longer go through, although the same files worked the week before. The affected ones are about 7 MB once base64-encoded, meaning converted to text for the request body.

Claude's maximum size per image depends on the platform:

| Platform | Maximum per image |
| --- | --- |
| Claude API | 10 MB (base64-encoded) |
| Claude Models on Google Cloud (Google managed) | 10 MB (base64-encoded) |
| Amazon Bedrock | 5 MB (base64-encoded) |
| claude.ai | 10 MB |

A 7 MB encoded photo fits the Claude API limit and exceeds the Bedrock one. The developer should check the size of the encoded data against 5 MB and shrink larger photos before sending. Switching to a URL or `file_id` source is not an option there, since Amazon Bedrock accepts only base64-encoded image sources.